**The skill flywheel**

The skill flywheel is the path by which one person's expertise becomes an organizational Claude capability. A skill is a set of instructions for a task, and the flywheel has four steps:

1. **Build:** an expert creates a skill and shares it with teammates.
2. **Vet:** a few colleagues test that it is effective and safe.
3. **Promote:** the department's champion adds it to the team plugin, which distributes it to every teammate.
4. **Spread:** the department forms a library of skills, each screened and approved by a department champion or admin.